Finn is sketching columns for a spreadsheet that will record each of his agency's Claude API telemetry exports: its name, its address, whether it is on, and which workspaces it applies to. He wants to know which of these he can fill in automatically.

List Telemetry Destinations, the beta organization endpoint `GET /v1/organizations/telemetry_destinations`, supplies them. In its example response, each object in `data` has these fields:

- `id` and `type`, where `type` is `"telemetry_destination"`
- `display_name` and `endpoint_url`
- `header_names`, an array of strings
- `state`, such as `{"type": "enabled"}`
- `traces` and `delivery_health`, both nested objects
- `workspaces`, such as `{"type": "all"}`
- `created_at` and `updated_at` timestamps

Finn's four columns map to `display_name`, `endpoint_url`, `state` and `workspaces`, and he can use `id` to identify each row.